A write refused for lack of permission should be reported back to Claude, and the same goes for permission issues that block a read or a new file. One suitable wording is "Error: Permission denied. Cannot write to file." Place it in a `tool_result` block with `"is_error": true`; this is how permission errors are handled for `str_replace_based_edit_tool`, the text editor tool of the Claude API.

```json
{
  "type": "tool_result",
  "tool_use_id": "toolu_01A09q90qw90lq917835lq9",
  "content": "Error: Permission denied. Cannot write to file.",
  "is_error": true
}
```